The Spara plugin, available in the Claude Marketplace, includes six tools whose names refer to leads, conversations and data fields. Leads are covered by `get_lead` and `list_leads`, conversations by `get_conversations` and `list_conversations`, and fields by `list_crm_fields` and `list_data_model_fields`. They belong to the 21 tools listed by Spara, a platform whose AI agents are described as working across the full sales cycle.